**Q: I'm the admin rolling out Claude Code at my company. I heard about enterprise managed settings. Where do I switch that on myself?**

When the feature launched, the way to enable it was through Anthropic. Claude Code 2.0.68, released December 12, 2025, added support for enterprise managed settings, and organizations were told to contact their Anthropic account team to enable it. Updating to 2.0.68 delivered the support, while getting it turned on meant that conversation with the account team.

To check that a machine has 2.0.68 or later, run:

```bash
claude --version
```